`/corporate-legal:closing-checklist`, a command in Anthropic's corporate-legal plugin, reports what is left to close on a deal, covering conditions, documents, consents and filings, together with the critical path. Its post-closing counterpart, `/corporate-legal:integration-management`, supplies a phased workplan, consent tracking and contract assignment at scale for a deal that has just closed. The plugin's cold-start-interview skill recommends the closing checklist as the first command to try for a user who has an active deal.